**`Left on disk` in a Claude Code plugin install error**

A `Left on disk` list can appear in the message for a failed Claude Code plugin install. It names folders that were set aside inside the plugin cache, which lives under `~/.claude/plugins/cache`. You don't need to delete them yourself. They are removed either by a later install of that plugin version or by a plugin cache cleanup.